Every deck that leaves Amara's design agency uses the same slide template, logo and typeface. She wants Claude's deliverables to carry them too, though there is nothing in a font file that Claude needs to study.

Such files belong in a skill's `assets/` directory. The skill-creator guide in the plugin-dev plugin (anthropics/claude-plugins-official) describes assets as files not intended to be loaded into context but used within the output Claude produces. Its use cases are templates, images, icons, boilerplate code, fonts and sample documents that get copied or modified. Three of its examples suit Amara:

```
assets/logo.png
assets/slides.pptx
assets/font.ttf
```

The guide gives two benefits. Output resources stay separate from documentation, and Claude can use the files without loading them into context. The directory is optional and is included when a skill needs files for the final output.